**The `managedSourcesBehavior` key in Claude Code**

`managedSourcesBehavior` decides how Claude Code treats additional managed settings sources when an organization delivers more than one to the same machine, for example an MDM policy along with a `managed-settings.json` file. It accepts two values. `"first-wins"`, the default, selects one source by rank. `"merge"`, which requires Claude Code v2.1.242 or later, combines admin sources. The ranking of sources doesn't change with the value: both settings order them identically.